A property-management company gives its tenant-support agent saved notes about each building. The developer sets beta headers by hand and is unsure about one call: the request that starts a session and connects those notes to it. It involves memory, so she is tempted to give it the memory header.

The endpoint decides the header. In Claude Managed Agents (beta), saved notes live in a memory store, a collection of text documents that persists across sessions. Attaching a store takes place on a session endpoint, through the `resources` array at session creation, and session endpoints use `managed-agents-2026-04-01`.

Her routing rule on the Claude API therefore has two branches. Creating a store or adding memories to it is a memory store request and sends `agent-memory-2026-07-22`. Creating a session, with or without a store attached, sends `managed-agents-2026-04-01`.